**Q: MCP server sits behind our firewall. What do I allow so Claude can get through?**

Allow the outbound ranges listed on Anthropic's IP addresses page. When a remote Model Context Protocol (MCP) server is added to Claude by URL as a custom connector, the connection originates from Anthropic's infrastructure, so those are the ranges your firewall has to let through. Claude needs to reach the server from the public internet on port 443. If the server actually runs on a private network that isn't open to the internet, and your organization is on an Enterprise plan, check whether an MCP tunnel fits instead.